**Eight unanswered questions and ten amendments**

Float formatting and index semantics were two topics the migration rulebook never addressed, and both gaps let visible behavior differences from the Python original slip into the rulebook-guided TypeScript port, Translation A. They were two of 8 distinct SILENCEs, meaning unanswered questions, found while translating toml 0.10.2's `encoder.py`. Missing rules, rather than mistaken ones, were named as the rulebook's weak point, and 10 amendments to the rulebook and inventory were queued in response. This diagnosis appears in the run1-toml difference report, part of Anthropic's code-migration-kit-with-claude-code repository.